# Configuration review: an Okta app for Claude on an Enterprise plan

A colleague submitted these Okta settings for Claude single sign-on (SSO) with SCIM provisioning, the method by which Okta creates assigned people in Claude automatically. SCIM is available on Enterprise plans and eligible Console organizations only. "WorkOS flow" refers to the WorkOS setup flow in Claude's Identity and access settings, which provides the values that Okta needs.

| Setting | Submitted value |
|---|---|
| Single sign-on URL (ACS URL) | From the WorkOS flow |
| Audience URI (Entity ID) | From the WorkOS flow |
| Name ID format | Not set |
| Application username | Email |
| Attribute Statements | None |
| Identity Provider metadata XML | Downloaded, not uploaded |
| Enable API integration | Checked; SCIM Base URL and API Token from the WorkOS flow |
| Test API credentials | Skipped |
| To App | Create Users only |

**Approved.** The ACS URL and Entity ID in the **Configure SAML** tab come from the right place, and Email is the correct Application username. The SCIM credentials were entered properly under **Provisioning** after clicking "Configure API Integration."

**Changes requested.**

1. Set **Name ID format** to EmailAddress.
2. Add an Attribute Statement named `email` with the value `user.email`. If **Enable group mappings** is on, the app also needs a Group Attribute Statement named "groups" whose filter includes every mapped Okta group.
3. Upload Okta's Identity Provider metadata XML in the WorkOS setup flow when it asks for the file. Downloading it is only the first half of that step.
4. Click "Test API credentials" to verify the SCIM Base URL and API Token, then save.
5. Under **To App**, enable **Update User Attributes** and **Deactivate Users** in addition to **Create Users**.